Lobby screens at a cinema chain are driven by a desktop signage editor, and a developer is wiring up the parts of an agent that look at it. He needs a full view, a close-up of the showtimes, and the pointer's location.

The Claude API's computer use toolset (`computer_toolset_20260801`, available on Claude Opus 5.5) has three member tools for this, and his application runs each one:

- `screenshot` takes `{}` and returns an image of the full display.
- `zoom` takes `region` as `[x0, y0, x1, y1]`, the top-left corner followed by the bottom-right corner, and returns an image of only that area.
- `cursor_position` takes `{}` and returns the cursor's `[x, y]` position as text, not as an image.

A close-up request carries this input:

```json
{ "region": [100, 200, 400, 350] }
```

A pointer query is answered with short text in screenshot pixels, such as `X=512, Y=384`.